**`cleanupPeriodDays` for Cowork (local mode)**

`cleanupPeriodDays` is a Claude Code setting that Claude Desktop also reads. For a Claude Enterprise organization under the HIPAA configuration, it holds the number of days that the organization's records policy lets a computer keep Cowork (local mode) tasks, meaning tasks that run locally in Claude Desktop rather than in the cloud. An administrator sets it in Claude Code's managed settings, and the value must be a whole number of 1 or more. When no managed value exists, Claude Desktop uses the value in the member's `~/.claude/settings.json`, or 30 days.